**Transcripts, Safety Cases and Sealed Safety Data: different exits**

Transcripts and Safety Cases already stored in a customer-owned Amazon S3 bucket remain there after the bucket is retired from Enterprise Frontier Safeguards (EFS), and they leave when the bucket's lifecycle rules expire them. Sealed Safety Data follows another path. Once Anthropic's access has been removed, it stays in the bucket until you delete it. EFS is in beta on Claude Platform, and both behaviors apply to a bucket you have stopped using.